**Q: Does Vaisala Xweather in Claude do day-by-day roundups or rolled-up data, or only point lookups?**

The Vaisala Xweather plugin lists tools for both conditions and daily summaries, and each comes in a plain version and an aggregated version. Its Claude marketplace listing gives these four names:

```
xweather_get_weather_conditions
xweather_get_aggregated_weather_conditions
xweather_get_daily_weather_summaries
xweather_get_aggregated_daily_weather_summaries
```

For day-by-day roundups, the relevant pair is `xweather_get_daily_weather_summaries` and `xweather_get_aggregated_daily_weather_summaries`. The other pair, `xweather_get_weather_conditions` and `xweather_get_aggregated_weather_conditions`, is named for weather conditions. In both pairs, the aggregated tool's name differs only by the word `aggregated` placed right after the `xweather_get_` prefix.